**In my automated runs, I'd like every subagent to follow one extra rule, including subagents spawned by other subagents. How?**

Use Claude Code's `--append-subagent-system-prompt` flag, which adds your text to the end of each subagent's system prompt:

```bash
claude -p --append-subagent-system-prompt "Cite file paths in every answer" "query"
```

Nested subagents receive the text too. The one exception is a forked subagent, which reuses the conversation's own prompt and so doesn't get the addition.

Two conditions apply. The flag takes effect only in non-interactive mode with `-p`, which means it does nothing in an interactive session, and it requires Claude Code v2.1.205 or later.